Someone who wants to change how the Claude app looks, whether that means a darker color scheme or a different typeface, needs to check which Settings layout they have. The older Settings layout keeps the theme and font choices under Settings > General. Otherwise, those choices are on their own page, Settings > Appearance.